Coding agents that edit GitHub Actions workflows in the anthropics/claude-agent-sdk-typescript repository have written security rules to follow. Those rules are in the repository's CLAUDE.md, which opens with the line "Guidance for Claude Code and other coding agents working in this repository." Security hardening for GitHub Actions is the file's only topic, covering the runner, the network allow list and the permission mode of jobs that call Claude.